Small sub-transactions like gas fees and staking rewards can be consolidated in TRES Finance into cleaner aggregated entries by means of rollup rules, which work on a daily or monthly basis. Finding the high-volume wallets and creating those rules is the eighth and final onboarding step, and it is left out when no wallet needs them. The `tres-onboarding` skill of the TRES Finance plugin for Claude Code invokes `tres-rollup-rules` for this purpose.